For a bicycle rental platform, a site reliability engineer is writing a runbook entry on withdrawing the company's encryption key from Claude Enterprise. Her draft says that withdrawing the key locks everything searchable. The company used projects for a year before it brought its own key.

That line needs an exception. With a customer-managed encryption key (CMEK), content indexed for search before the key takes effect stays under Anthropic's key until it's updated or deleted. Revoking the customer's key doesn't lock that older indexed content.

The cutoff is the moment the key takes effect, which is up to a day after it is added. Chats and project files added or updated after that moment are indexed under the customer's key. Her runbook should state that an untouched file from the earlier year stays indexed under Anthropic's key until someone updates or deletes it.